The Query Routing Playbook, stored as `query-routing-playbook.md`, is the document that the partner-built Zoom plugin for Claude names for canonical routing guidance and handoff structure. The plugin's reference file "Interview Answer: Routing with zoom-general", in the anthropics/knowledge-work-plugins repository, links to it after giving a short four-step answer on routing with the `zoom-general` triage skill:

```markdown
- [Query Routing Playbook](query-routing-playbook.md)
```